When Claude has written a plugin's contents for you, look them over before you depend on them. That means reading through each skill, command, and connector inside, and signing in to whichever connectors came bundled. Both tasks start from the plugin's own page, which you open by selecting the new plugin at `claude.ai/customize/plugins/yours`. These checks are part of the review that follows saving a plugin from **Create with Claude** in claude.ai or the Claude desktop app.